**Do the MCP tunnel compromise commands work for my install as written?**

*Our Claude Enterprise tunnel has a custom install name and is deployed with Kustomize. What do I change?*

These defaults hold unless a step says otherwise:

- **Helm:** commands use `values.yaml` and the name `mcp-tunnel`.
- **Docker Compose:** commands run in the install's deployment directory.
- **Another install name:** put that name in place of `mcp-tunnel` in each of the install's steps and commands.
- **Argo CD or `kubectl apply`, including Kustomize:** follow the Helm instructions wherever your tool has none of its own.

For your setup, use the Helm instructions with your name substituted, and watch for `kubectl apply` notes. Stopping the stack, for example, leaves out `helm uninstall`.